**Fields in the Claude Tag Snowflake connect form**

The Snowflake connect form in Claude Tag has two fields to fill in. **Claude's programmatic access token** takes the token generated in Snowflake for the agent's dedicated user. **Allowed websites** takes the Snowflake account's host, for example `yourorg-youraccount.snowflakecomputing.com`. The form opens when an admin clicks **Add** and selects **Snowflake** under **Organization settings > Claude Tag > Claude's connectors**.